**Same repository, different source**

Pointing at the same GitHub repository isn't enough for Claude Code to treat two marketplace sources as equal. A URL beginning `https://github.com/` is recorded as a `git` source, so it differs in type from a `github` source. Leaving out a `ref` that the declaration sets also breaks the match. Type and every field value must be identical. This rule applies when Claude Code checks a marketplace you add against its `extraKnownMarketplaces` entry in user or managed settings.